**Worked example: three webhook-driven sessions, traced from trigger to result**

Suppose a team runs three projects from Anthropic's claude-quickstarts repository, each built on Claude Managed Agents and each relying on webhooks. Here is what happens in each during a working day.

**A question in Slack.** An engineer writes an `@mention` to the bot from Managed Agents: Slack. The mention creates a Managed Agents session, and the channel and thread go into the session's metadata. When the `session.status_idled` webhook fires, it reads that metadata back and posts the reply in the thread. This is a stateless webhook bridge, with no database and no long-lived connection.

**A request in Linear.** Managed Agents: Linear is also a stateless webhook bridge, built on Linear's Agent Platform. An `AgentSessionEvent` creates the Managed Agents session, with the Linear session and organization IDs saved as session metadata. The `session.status_idled` webhook later retrieves those IDs and posts the agent's reply as a comment.

**An error in production.** Managed Agents: Sentry Autofix, which uses the Sentry MCP server, runs a webhook-driven session for each Sentry issue. The agent reads the stack trace along with Seer's root cause analysis, writes a failing test that reproduces the bug in a mounted GitHub repository, and pushes a branch. The host then opens the pull request through a custom tool, so a person reviews every fix.

The three runs end in three places: a Slack thread, a Linear comment and a pull request awaiting human review.